**Repository access in the Claude GitHub App installation**

**Repository access** is the list on GitHub, inside the Claude GitHub App's installation, that you check when a repository is still missing from a Claude Code project's repository list after you've finished GitHub setup. For a personal account, open the installation at github.com/settings/installations and confirm that the repository appears under that heading. Projects, in which Claude runs related tasks as parallel threads, are a public beta on Pro, Max, Ultra, Team, and Enterprise plans.